Project activity is never counted twice for the same user and day when Claude Enterprise Analytics API user activity is filtered by a classic project ID. The test is whether that user sent a chat message that day in Chat and Cowork unified, which brings Cowork's features into claude.ai chat. If not, look in `chat_metrics`. If so, the whole day's project activity is in `chat_cowork_unified_metrics.chat`.